A QA engineer, Ingrid, files a bug against an investing assistant built on Claude: a lookup for stock data also brought back an interest calculator. The developer copied the search logic from the Claude Cookbook recipe "Tool search with embeddings" (November 24, 2025).

This is how the recipe's Python search works. It ranks tools by similarity score and returns the top `top_k`, the requested number of tools, with no similarity cutoff:

```python
top_indices = np.argsort(similarities)[-top_k:][::-1]
```

Weak matches can therefore fill the remaining slots. The recipe's own test, "stock market data" with `top_k=3`, returned:

```
1. get_stock_price (similarity: 0.524)
2. get_market_news (similarity: 0.469)
3. calculate_compound_interest (similarity: 0.244)
```

Ingrid can recognize such a match by its low `similarity_score`, which the search includes with each result. The third tool appeared because three were requested.